A business on Xero meets a "ledger" requirement just as one on MYOB, NetSuite, QuickBooks or Zoho Books does, and Stripe opens a payments requirement as PayPal or Square would. HubSpot, Monday.com, Salesforce and Zoho CRM are interchangeable where a CRM is called for, while Shopify or Square, which hold orders and stock, qualify as a storefront. This unranked treatment follows the rule "Gates are categories, not vendors" in the connector map of Anthropic's Small Business plugin.